Teams moving from Claude Sonnet 4.6 to Claude Sonnet 5 have a measured reason to clean up their prompts. In a support-desk evaluation that Anthropic ran across that migration, each ticket became less expensive while accuracy held level. The savings came from the prompt audit, the check for wording written for another model that Claude Code runs with `/claude-api prompt-audit`.